**How to strip method and path override headers with the self-hosted Agent Proxy**

A server can follow the method or path named in a header such as `X-HTTP-Method-Override` or `X-Original-URL`. If a rule in your request hook or a limit in a Claude Tag bundle depends on method or path, remove the override headers that the server honors. In Claude Code's self-hosted Agent Proxy, that job belongs to the strip setting.

1. **Choose stripping over redaction.** The proxy refuses to start if `SELF_HOSTED_AGENT_PROXY_REDACT_HEADERS` names a method or path override, as it does for other headers that Anthropic's check reads or that frame the request (`Content-Type`, `Content-Length`, `User-Agent`, and `Origin`, for example), for `Authorization`, whose value the proxy removes from every check, and for any name containing `*`.

2. **Write the list.** Names are separated by commas. The strip setting is the only redact or strip setting that accepts a prefix ending in `*`:

   ```
   SELF_HOSTED_AGENT_PROXY_STRIP_HEADERS=X-HTTP-Method*,X-Method-Override,X-Original-*,X-Rewrite-URL
   ```

3. **Confirm that no tool needs these headers.** List only headers that every tool in your sessions can do without. Calls to the Anthropic API are stripped too, so adding `Authorization` to the list means you must register runners directly.

4. **Set the variable and restart.** The setting is an environment variable. Put it in the proxy's systemd service file on a VM, or in the pod spec in Kubernetes, and then restart the proxy.

After the restart, the session's copy of each listed header disappears from every request that the proxy decrypts. The host and the request hook no longer receive it, and Anthropic's check gets its name alone. One exception remains: a header set by a saved credential is still delivered to the host.